Limiting what a single Claude Managed Agents session may spend starts with the `budget` field on `sessions.create`; the amount is counted in cents, which makes "500" equal to $5. The ceiling is enforced through a `budget_reached` pause, spending shows up in `session.usage` snapshot events and `usage.list_cost`, and `sessions.update` raises, lowers or removes the cap. In the anthropics/claude-cookbooks repository, the notebook devoted to this is `CMA_cap_session_spend.ipynb`.